Update Slack Channel and Set Up Slack Channel, two requests in the Claude Tag API (beta, Claude Enterprise organizations only), can each end a channel's running sessions when they change its `guest_policy`, the setting for what Claude does while a Slack guest is present. A body that changes the policy looks like this:

```json
{"settings": {"guest_policy": {"type": "restrict"}}}
```

The sessions end in the background. The API sends its response without waiting for them to end.